During a tooling review, an engineering manager named Kenji challenges a proposal to adopt Claude Code. He assumes that a coding assistant must catalog a whole repository in advance to be useful, and he reads the lack of such a step as a missing feature.

Claude Code leaves out full codebase indexing, and Anthropic gives a reason. It finds that searching and reading files on demand is more effective and more flexible than indexing everything, because Claude Code is good at sifting through a codebase to gather the context it needs on the fly. In practice, Claude Code has a system prompt and a series of navigation tools. When a task calls for knowledge of some part of the code, it runs a search tool and reads files on command, with no vector database involved.